`ant beta:sessions connect` is a command added in version 1.32.0 of the ant CLI, as described in Anthropic's changelog entry of September 10, 2026. It follows a Claude Managed Agents session live from the terminal. While connected, the user can send messages and can allow or deny tool calls that are waiting for approval.

```
ant beta:sessions connect
```